**First-commit timing in the Long-Horizon Coding Agent Demo**

The agent in Anthropic's archived Long-Horizon Coding Agent Demo takes 20-30 minutes before its first commit, because it builds up a large batch of files first. The onboarding guide lists the agent's model as `us.anthropic.claude-opus-4-6-v1` via Amazon Bedrock. Once commits exist, a post-commit hook and a background push loop handle pushing them. If no commits have appeared after 30+ minutes, the guide says to check CloudWatch logs for errors.